"How to prepare for AI-driven code modernization projects" is an article that Anthropic published on September 23, 2026, written by Jonah Ezekiel and Lexie Tonelli. It belongs to Notes from the Field, a series in which Anthropic forward deployed engineers share best practices inspired by real customer deployments. The article is filed under the product Claude Code and draws on the engineers' experience managing large code modernization projects. Its subject is how to organize AI-driven modernization for critical systems and regulated enterprises.